No screenshot is needed to find the Search button when a page's elements have already been listed with references. Given the line `button "Search" [ref_4]`, `claude-opus-5-6` can click `ref_4` in its following turn, and `link "Documentation" [ref_1]` offers the same shortcut for that link. Lines like these make up the text block that your application returns for `read_page`, one of the member actions of the Claude Platform browser use tool.